**My roadmap has an MCP specification release in December 2026. Is that still the plan?**

That entry needs updating. The transition proposed in SEP-3398, the Model Context Protocol process proposal accepted on 2026-10-14, moves the December 2026 release target to late March 2027. After that release the recurring cadence follows, with a specification release every six months, generally on the last Tuesday of March and September. Replace December 2026 with late March 2027, and plan for March and September afterward. For the precise day, use the cycle's published calendar, in which the release managers confirm the exact date.